An architecture firm uses Claude Enterprise to draft project bids. Its IT developer reviews usage after the fact, but by then an off-limits request has already been answered. She wants her own system to decide beforehand.

Inference hooks, offered only to Claude Enterprise organizations, work through a verdict round trip. The data chosen for checking, by default prompts and tool calls, is sent to the organization's AI security server, an HTTPS endpoint that the organization chooses. The item is held until the server returns a verdict of allow or deny, before Claude processes it.

Settings determine what the verdict does. With **Enforce verdicts** off, the server is never contacted. With it on and **Mode** set to **Shadow mode**, verdicts come back but a deny blocks nothing. With it on and **Mode** set to **Allow the request** or **Block the request**, a deny blocks the request.